During code review, Hassan notices that a colleague's MCP server decodes the progress data returned by the client and writes the values straight into a work-item update. The comment beside it reads, "We generated this ourselves, no check needed."

Model Context Protocol proposal SEP-2322 (Multi Round-Trip Requests, created 2026-02-03) rules that out. The data is `requestState`, the string a server sends in an incomplete response and receives again on the retry. A server that gets a request containing `requestState` MUST always validate it, because the value passed through the client, an untrusted intermediary.

The colleague's server uses plaintext state, so a further rule applies: it MUST treat the decoded values as untrusted input and validate them the same way as any client-supplied data. Hassan asks that a decoded resolution be checked against the allowed values ("Fixed", "Won't Fix", "Duplicate", "By Design") before the update runs.